A site foreman, Dmitri, has Claude for Android compose an email listing next week's concrete deliveries. The preview in the conversation looks tidy, but once he taps the card and his email app opens, the layout isn't quite the same. He wonders whether he has to start over.

He doesn't. Android mobile apps may format content slightly differently than Claude does, so a small mismatch between Claude's preview and the destination app (the email, messaging or calendar app that receives the content) can happen. Content that Claude for Android hands over can always be edited in the destination app before it is sent or saved. Dmitri adjusts the pre-filled text in his email app, reviews it, and sends it as he normally would. The same applies to a drafted text message or calendar event.